**What happens at runtime to hosts outside the environment's list**

In a Claude Managed Agents cloud environment with `limited` networking, a host that `allowed_hosts` does not match is unavailable to both web tools, but the symptoms differ. Search results from that host are omitted from what `web_search` gives the agent. Asking `web_fetch` for a URL on that host produces an error result with the code `url_not_allowed`. The beta header for Managed Agents is `managed-agents-2026-04-01`.